**An extra field on the browser tool entry breaks the request**

Adding a `name` to the browser tool's declaration makes the Claude API answer with `invalid_request_error`:

```json
{ "type": "browser_toolset_20260801", "name": "browser" }
```

The same rejection follows from `strict: true`, from `input_examples`, from entry-level `defer_loading`, and from listing a code execution caller in `allowed_callers`. These options are unsupported on client toolsets, where one `tools` entry gives Claude a group of member tools that your application executes. The browser use tool, `browser_toolset_20260801`, is such a toolset.